Product line codes are ready to go at a cosmetics brand, but the developer is missing the other half: the identifiers of the claude.ai projects where brand teams bundle their chats. Copying from the browser's address bar won't supply them.

Projects that bundle chats are classic projects. Requests for project tags (labels such as `cost_code` set to `CC-4410`) identify a classic project by an ID that starts with `claude_proj_`, which differs from the ID in its claude.ai URL. There are three places to get it:

* a CSV export in claude.ai
* the Analytics API
* the Compliance API

Using the Analytics API requires the `read:analytics` scope on the Enterprise Admin API key. A scope can't be added to a key later, so the developer asks for it together with `write:project_tags`. The Admin API for project tags is in beta for eligible Claude Enterprise organizations.